A travel itinerary builder reconnects after a network blip and shows two faults. The agent is stuck on a hotel lookup that it requested during the outage, and a few messages print twice.

Both are handled by the last reconnect step for Claude Managed Agents in the C# SDK (beta, under `client.Beta`). After opening a new stream and finding that the session isn't finished, the client goes through the whole event history, read with `(await client.Beta.Sessions.Events.List(session.ID)).Paginate()`, and answers every tool call that it shows still waiting. The history is needed because a new stream delivers only later events, and the hotel lookup was requested before it opened.

The client then reads the new stream and skips any event ID that it has already handled. That removes the repeated messages. A call that looks waiting may already have run, so the client must never start one twice.